**`StructuredOutputConfig` in the Anthropic Java SDK**

`StructuredOutputConfig` is a client class for combining `Class<T>` structured outputs with other output options. A `Class<T>` structured output is one specified through a Java class. The Anthropic Java SDK added `StructuredOutputConfig` in version 2.54.0, released on 2026-08-13, so earlier versions do not contain it.